**Q: When Claude Code fetched certain web pages it used to get little but stylesheet junk and never reached the article. Was that ever fixed?**

It was fixed in Claude Code 2.1.105. The `WebFetch` tool, which fetches web pages, now strips the contents of `<style>` and `<script>` elements from those pages. The problem came from the content budget: on CSS-heavy pages, the budget could be exhausted before the actual text of the page was reached. With style and script contents removed, CSS-heavy pages no longer use up the budget that way.